# Worked example: lengthening a prompt to make it cacheable on Claude Haiku 4.5

A classifier on the Claude API sends the same 4,000-token instruction prefix to Claude Haiku 4.5 twenty times within five minutes. Prompt caching could reuse that prefix, but the minimum cacheable prompt length for Claude Haiku 4.5 is 4,096 tokens, the same as for Claude Opus 4.6 and Opus 4.5. The prefix falls 96 tokens short.

Measure cost in units, where one unit is the base price of one input token. Only the prefix is counted here.

**Option A: leave the prefix alone.** Nothing is cached, so every request pays regular input: 20 × 4,000 = 80,000 units.

**Option B: add 100 tokens of useful examples.** The prefix is now 4,100 tokens, with a `cache_control` marker at its end.

- The first request writes the cache. A write with the 5-minute TTL (time to live) costs 25 percent more than base input: 4,100 × 1.25 = 5,125 units.
- The other nineteen requests, sent after the first response starts, read 19 × 4,100 = 77,900 tokens from the cache. At the general read rate of 10 percent of base input, that comes to 7,790 units.
- The total at that rate is 12,915 units.

The 10 percent figure is illustrative, because the price of a cache read differs by model. For a real estimate, multiply 77,900 by the read rate of the model in use and add 5,125.

Frequent reuse drives the saving. A single request would cost 4,000 units under option A and 5,125 under option B. Expansion is worth considering when a prompt is both reused often and only slightly too short.